**`SDKAuth` and `AuthContext` (Zoom Meeting SDK for Linux)**

`SDKAuth` is the method a Zoom Meeting SDK Linux bot calls to authenticate. It belongs to the auth service obtained from `CreateAuthService(&auth_service)` and receives an `AuthContext` whose `jwt_token` field holds a JWT generated from the SDK credentials. The Zoom plugin's guide "High-Level Scenarios for Meeting SDK Linux" marks this JWT step as stable across SDK versions. In the guide's example, `getJWTToken()` supplies the token.

```cpp
AuthContext auth_ctx;
auth_ctx.jwt_token = getJWTToken();  // Generate from SDK credentials
CreateAuthService(&auth_service);
auth_service->SDKAuth(auth_ctx);
```